An identifier that begins with `tcrt_` uniquely names a tunnel certificate. In the Anthropic Terraform provider, it appears as the `id` attribute of each entry in the `items` list of the `anthropic_beta_tunnel_certificates` data source. To find out which tunnel a listed certificate is registered against, read the neighbouring attribute on the same entry, `tunnel_id`.

```hcl
data "anthropic_beta_tunnel_certificates" "certs" {
  tunnel_id = "tnl_..."
}

output "first_certificate_tunnel" {
  value = data.anthropic_beta_tunnel_certificates.certs.items[0].tunnel_id
}
```